Show notes for a podcast network are drafted through the Claude API, and the developer has noticed that the same episodes take different times, and score differently, from one run to the next. He cannot say how large a change has to be before it means anything.

The opening step of a measured latency search (many latency changes compared on an eval, under an approved budget) supplies that figure. The baseline run comes first and contains no candidate at all. He runs the current setup alone, twice, side by side, over the same tasks. Nothing differs between the two runs, so the gap between them is the noise, and he records it in seconds and in quality. Only after that does he write the decision rules with their numbers filled in, such as the margin around the quality bar.